A department head has to announce a reorganization and prepare a short slide deck about it. She has Claude open, but she is unsure which parts of the job to hand over.

Claude Academy, Anthropic's resource for learning to use AI, treats that decision as part of using AI well. Anthropic wrote on August 20, 2026 that most AI learning focuses almost exclusively on a user's conversation with an agent. It called that conversation critical but said the moments surrounding AI use are just as important. Learners are encouraged to ask which tasks should be delegated to AI in the first place and which should stay with them. One of Anthropic's examples matches her case: draft the sensitive parts of a memo yourself and leave the summary slides to AI. Another is to have Claude help with exploratory data analysis while doing the final checks yourself.